A travel-booking assistant starts each chat with search tools only and should gain payment tools once the traveler picks a flight. The developer has been loading every tool from the first message, because she wants to keep the prompt cache intact through a long conversation.

Mid-conversation tool changes on the Claude API address this. The feature lets an application add or remove tools between turns of a conversation while preserving the prompt cache. It launched in beta on July 24, 2026, on Claude Fable 5, Claude Mythos 5, Claude Opus 4.8, and Claude Opus 5.

To use it, she includes the beta header in her requests:

```
anthropic-beta: mid-conversation-tool-changes-2026-07-01
```

With one of those four models, the assistant can then pick up the payment tools at checkout and drop the search tools it no longer needs.